**That export was made in another organization. Choose an export made in this organization.** is an error that Claude Desktop on third-party (3P) can show when a user imports an export file on a new device. Moving data by export requires the old and new devices to be in the same organization. The user's next step is to ask an administrator to check that they are.